**Q: If a Stable MCP extension ships a breaking change, which behavior do a client and server get, and does the extension get renamed?**

They get the behavior defined for the protocol revision they negotiate. Under SEP-3392, the Model Context Protocol's Extension Lifecycle process (created 2026-09-25), breaking changes to a Stable extension appear only in a new revision, keyed to a core protocol revision. A revision MUST NOT change behavior already defined for an earlier protocol revision, so a pair that still negotiates `2026-07-28` keeps the behavior defined for `2026-07-28`.

No new identifier is needed for such a change. The single case for a new identifier is when the old and the new behavior must coexist under one protocol revision.